**Q: I keep rerunning the Claude Approvals check hoping our risk classifier changes its mind, and now it shows the same result every time. Is it stuck?**

It has probably hit the repeat limit. In Claude Approvals, which is in public beta for Team and Enterprise organizations, a `repo/` classifier (a custom one defined under `.claude/classifiers/`) normally repeats its last answer once it has given three answers on the same diff. Further reruns on unchanged code normally return that same result.

Two actions let the classifier run again. You can push a commit that changes the diff, or you can merge a change to the classifier's definition or prompt, meaning `def.yml` or `prompt.md`. An edit to either file counts only once it's on the default branch.